`max` effort on Claude Opus 4.7 should be reserved for frontier problems. Effort is the Claude API setting for how many tokens the model spends on a response, passed as `output_config.effort` in the Messages API. On most workloads, `max` adds significant cost and returns relatively small quality gains. On some structured-output tasks, or tasks less sensitive to intelligence, it can lead Claude Opus 4.7 to overthink.